Five subject areas make up the coverage advertised for one financial news plugin in the Claude marketplace: equities, fixed income, commodities, FX (foreign exchange) and macroeconomics. News on all five is described as real-time and low-latency. The service making this claim is MT Newswires, whose marketplace listing says that its MCP server delivers the news across those areas.